The Claude for Legal artifact gallery holds nine access-to-justice artifacts, according to the changelog entry in which Anthropic announced it. Nonprofit and public interest organizations built five of those nine. An artifact is an interactive tool, such as a tracker or a dashboard, and the gallery also contains artifacts for specific legal tasks, including Regulatory horizon scan and Playbook deviation board.